`artifact_public_browsing_enabled` and `artifact_shared_browsing_enabled` look alike but track different settings in the Claude Compliance API's `ClaudeOrganizationSettingsUpdated` activities (`GET /v1/compliance/activities`). The public one covers the setting that lets members browse public artifacts and their creators in Explore. The shared one covers the setting that lets members browse a list of the artifacts shared across the organization. Both carry optional, nullable boolean values in `previous_value` and `current_value`.